**Can I count on automatic retries for a long streamed answer?**

*We generate long reports with the Claude API from a Rust service. I assumed the SDK quietly retries whenever something goes wrong, so I wrote no recovery logic around streams. Is that safe?*

That assumption doesn't hold for a stream that is already underway. After a stream has started, the Rust SDK makes no retry attempt. If the API reports an error partway through, your code receives it as `anthropic::StreamError::Event`, and calling `kind()` on it is possible. Whether to send the request again is a decision for your service. Bear in mind that if you were printing or forwarding text as it arrived, part of the report may already have gone out when the error shows up.